Tomás has written a small HTTP helper in Go to change one of his game studio's agent environments. He guessed that the change should be a PUT or PATCH request, and he would rather stop guessing at verbs and URLs.

In the Anthropic Go SDK, reading and changing an environment are beta methods that share one path, /v1/environments/{environment_id}. `client.Beta.Environments.Get` sends GET to it, and `client.Beta.Environments.Update` sends POST to it.

```go
// query is an anthropic.BetaEnvironmentGetParams
env, err := client.Beta.Environments.Get(ctx, environmentID, query)

// params is an anthropic.BetaEnvironmentUpdateParams
updated, err := client.Beta.Environments.Update(ctx, environmentID, params)
```

Each method takes the environment's ID as the string after `ctx`. Both return `*anthropic.BetaEnvironment`, so a single function in Tomás's code can display the environment before and after the change.